After inheriting a twenty-year-old inventory application, a contract developer named Luis found that changing one module broke another that seemed unrelated. The people who wrote it had left, and nothing recorded which parts relied on which. Before trying an AI coding tool on the problem, he wanted to see one working on old code.

"Transform Legacy Systems into Strategic Assets: Code Modernization with AI," an on-demand webinar from Anthropic and Deloitte, includes that kind of showing. Among its listed topics are "Live Technical Demonstrations," in which viewers see Claude Code analyze legacy codebases and extract hidden dependencies. A dependency is a link where one piece of code relies on another, and hidden ones are the sort that caught Luis by surprise. By watching the demonstrations, he can see Claude Code carry out both the analysis and the extraction before deciding how to approach his own application.